At a boutique hotel, a concierge bot can reserve spa slots by calling a booking function, and its output is also meant to follow a schema the developer defined. The first version of the handler had one rule: if the reply contains anything that looks like a booking request, act on it.

The Claude API gives a firmer basis for that decision in the response's `stop_reason` field. When the value is `tool_use`, Claude wants a tool called, so the application executes the tool and continues. When the value is `schema_enforcement_failed`, the output never matched the developer's schema, so the application discards it and runs no tools, however plausible the content looks.

```typescript
if (response.stop_reason === "tool_use") {
  // execute the booking tool, then continue
} else if (response.stop_reason === "schema_enforcement_failed") {
  // discard the output; run no tools
}
```

This TypeScript branch keeps non-matching output from reserving a slot.